**Q: I've run comment-triggered DM flows before. Which pieces of copy does the Saypage plugin for Claude write for one?**

That job belongs to the plugin's `dm-writing` skill. Its description in the Claude marketplace says that it writes the messages and the button labels of a Saypage comment-to-DM automation, the flow that sends an Instagram direct message after someone comments. Five pieces are named: the opening message, the link message, the follow request, the email request and the public reply. The skill also has a second use apart from writing the automation's copy, which is helping you answer someone who wrote first.